**Picking `effort` for computer use on Claude Opus 4.7**

*We run desktop automation on Claude Opus 4.7. Which effort level should we start from, and what do we drop to for the big overnight queue where spend matters?*

Start with `effort` set to `high`, and use `low` for the overnight queue. Anthropic's internal benchmarking of the `computer_20251124` tool suggests `high` as the default on Claude Opus 4.7, with `low` for workloads that are high-throughput or cost-sensitive.

That advice is specific to this model and tool version. Claude Opus 4.7 supports computer use only through `computer_20251124`, which requires a beta header. Other models using the same tool get a different recommendation: for Claude Sonnet 4.6 and Claude Opus 4.6, the suggested default is `medium`.